Claude won't answer in the cross-office events channel, so Mei, an office coordinator, tries a way around it. She opens a different Slack conversation and asks Claude to post the catering announcement into the events channel for her. Claude declines again, with a message ending "shared across multiple workspaces and Claude can't verify whether it includes guests".

The detour fails because Claude Tag's guest check covers requests made from another conversation as well as mentions inside the channel. With **How should Claude work in channels with guests** set to **Restrict** for the target channel's scope, Claude refuses when it can't verify that channel's membership, most often because the channel is shared across an Enterprise Grid organization. Mei can point her request at a channel that belongs to a single workspace.